**Q: My understanding is that when you give Claude a PDF it just pulls out the text and ignores anything visual. My files are full of graphs, so is it useless for them?**

That understanding is mistaken. Claude's PDF processing through the Claude API goes beyond simple text extraction. Besides the text content throughout the document, Claude can analyze the images and charts embedded in the PDF. Send the file as a `"document"` content block with the media type `"application/pdf"`, then add a text block asking about the visual material, for example what trend a particular chart shows or what a photo depicts. The graphs travel inside the PDF itself, so the same document block serves questions about the written text and questions about the figures.